**Briefing: the Feature Dev plugin**

*What it is.* Feature Dev is a plugin offered through the Claude marketplace. Its listing, at claude.com/marketplace/plugins/feature-dev, summarizes it as a "Comprehensive feature development workflow with specialized agents for codebase exploration, architecture design, and quality review."

*Adoption.* The listing showed 256,017 installs.

*The approach.* The plugin is a structured workflow of seven phases meant for building features systematically. Its stated contrast is with jumping straight into code. Before any implementation, the user is guided to understand the existing codebase, to clarify requirements, and to design the architecture with care. Quality reviews are conducted on both sides of implementation, before it and after it.

*The agents.* Three specialized agents do focused parts of the work. Their names are `code-explorer`, `code-architect` and `code-reviewer`, and they correspond to the three areas in the listing's summary line.

*On design choices.* The `code-architect` agent does not settle on one plan and present it as the only route. It proposes multiple implementation approaches and spells out the trade-offs of each.

*On review output.* Findings from `code-reviewer` come with confidence scores. They cover three categories: bugs, security issues and violations of conventions.